Claude Sheets, the Artifacts with `artifact_type` `claude_sheets`, download from the Compliance API's Download Code Artifact Content endpoint only when the request sets `multi_file_format=zip`. The ZIP has no `files.json` and holds a single file, `01-<id>.xlsx`, where `<id>` is an opaque identifier. All of the Sheet's tabs are in that file. If the Sheet has dropdowns, one extra hidden tab lists their options. Charts, conditional formatting and comments are left out, among other things.